"Leading with the paid lever" is a pitfall in reporting Claude API latency optimization. A paid lever is a change that buys speed with extra money. The pitfall occurs when a faster but more expensive configuration is reported with no result at no extra cost beside it, which hides what the other changes did. The fix is to open with two results side by side whenever such a lever was measured: the best at no more than today's cost, and the best within the user's cost limit.